**Q: Claude used to ask before looking things up in Microsoft 365. After an update it just reads without a prompt. Did IT change a policy?**

The update alone can explain it. In Claude Desktop on third-party (3P) deployments, when no `toolPolicy` (the administrator's per-tool approval setting) is set, version 20.3155.0 or later uses the built-in Microsoft 365 connector's read-only tools without asking the user in the Claude tab. A later release also affects write tools: in Claude Desktop 20.12914.0 or later, approvals for most Microsoft 365 write tools can last longer. An administrator who wants a prompt on every call to a particular tool can set that tool to `"ask"` in `toolPolicy`.